**ORTEX plugin shows "Verified" in the Claude marketplace. What does that mean?**

"Verified" is the developer tier that the ORTEX plugin holds in the Claude marketplace. The marketplace explains the label this way: "Verified plugins come from developers whose identity Anthropic has verified." The tier is therefore a statement about who the developer is. In this case the plugin is listed as made by ORTEX, whose proprietary stock and financial data, led by short interest, the plugin brings inside Claude.